A payments engineer runs a fraud check through the Claude API, and the verdict is useless once authorization times out. He needs a reply that is still arriving to be cut off on time.

The Claude Cookbook on latency optimization does this in the Python SDK with a watchdog timer. `threading.Timer(left, stream.close)` closes the connection when the remaining seconds run out, which stops the event loop with an error. The timer is cancelled in a `finally` block, and `TimeoutError` is raised if the deadline has passed, because the watchdog may have cut the reply short. A connection that goes completely silent can run past the deadline: it ends once no data has arrived for as long as was left when the request was sent.

```python
request["timeout"] = deadline - time.perf_counter()
with client.messages.stream(**request) as stream:
    left = max(0.0, deadline - time.perf_counter())
    watchdog = threading.Timer(left, stream.close)
    watchdog.start()
    try:
        for event in stream:
            pass  # handle each event
        message = stream.get_final_message()
    finally:
        watchdog.cancel()
if time.perf_counter() >= deadline:
    raise TimeoutError
```